Request and response bodies are the JSON documents that travel between your code and the Claude Messages API. In a tool loop, where Claude calls a tool and your code returns the result, one tool call produces two requests and two responses. Reading them field by field helps in two situations: when you call the Claude API with no SDK, and when you need to debug what your code is sending.